# Claude Code 2.1.147 to 2.1.154: A Timeline of Shifting Commands

Several commands in Claude Code, Anthropic's agentic coding tool for the terminal, changed meaning across a short run of releases. This timeline follows code review, background sessions and model selection.

**2.1.147.** The `/simplify` command was renamed `/code-review`, and its job changed with its name. It reported correctness bugs at an effort level chosen by the user, and the `--comment` flag posted the findings as inline GitHub PR comments. The earlier cleanup-and-fix behavior was removed in this release.

```
/code-review high
/code-review --comment
```

The same release strengthened pinned background sessions, which are pinned with `Ctrl+T` in `claude agents`. A pinned session stayed alive when idle, was restarted in place to apply Claude Code updates, and was shed under memory pressure only after non-pinned sessions.

**2.1.152.** Fixing came back through a flag. `/code-review --fix` applied review findings to the working tree after the review finished, surfacing reuse, simplification and efficiency suggestions. In this release, typing `/simplify` invoked `/code-review --fix`.

**2.1.153.** The `/model` command began saving the selection as the default for new sessions, which matched the IDE. Pressing `s` in the picker switched models for the current session only. Because `s` replaced the `d` action, anyone who had customized the `modelPicker:setAsDefault` keybinding was told to rename it to `modelPicker:thisSessionOnly` in keybindings.json.

**2.1.154.** `/simplify` changed again. It began running a cleanup-only review (reuse, simplification, efficiency, altitude) and applying the fixes, instead of running the full `/code-review --fix` bug-hunting review.